Taking inventory of the Agent Skills in a Claude Platform workspace means getting each Skill's ID, its display name and whether it is Anthropic pre-built or custom. Those values are `skill.id`, `skill.display_name` and `skill.source.type` in the Python SDK. Both kinds come back unless a `source` filter restricts the skill type. The method for this job is `client.skills.list()`, limited below to custom Skills.

```python
client = anthropic.Anthropic()

for skill in client.skills.list(source="custom"):
    print(f"{skill.id}: {skill.display_name} (source: {skill.source.type})")
```